**Fourteen error attributes for a paused deployment's failed run**

Fourteen read-only attributes name the kinds of error that the beta Anthropic Terraform provider can report for the failed run behind a paused deployment. By suffix, five are archived errors: `agent_archived_error`, `environment_archived_error`, `memory_store_archived_error`, `vault_archived_error` and `workspace_archived_error`. Five more are not-found errors: `environment_not_found_error`, `file_not_found_error`, `session_resource_not_found_error`, `skill_not_found_error` and `vault_not_found_error`. The remaining four are `mcp_egress_blocked_error`, `organization_disabled_error`, `self_hosted_resources_unsupported_error` and `unknown_error`. All 14 belong to one nested schema of the `anthropic_beta_deployments` data source:

```
items.paused_reason.error.error
```